Three administrators at a logistics startup share a spreadsheet where each is supposed to note every settings change. The row about whether Claude Code shares data has been empty for months, and nobody remembers who last flipped the setting.

Marek, the newest of the three, can replace that row with the activity feed of the Claude Compliance API. The feed uses two types for an organization's Claude Code data sharing: `org_claude_code_data_sharing_disabled` when it was disabled and `org_claude_code_data_sharing_enabled` when it was enabled. He passes both in the `activity_types[]` filter of `GET /v1/compliance/activities` to get the changes in each direction.

Both types carry an `actor`, plus optional `current_value` and `previous_value` fields that are boolean or null. A page can hold fewer than `limit` activities while `has_more` is `true`, so Marek keeps paging until `has_more` is `false`.